**Reading what the helper agents actually did**

Felix's research agent delegates work to helpers, and one final report contains a wrong figure. The main conversation shows only that a helper returned an answer, and he wants to see the exchange that produced it.

In the Claude Agent SDK for TypeScript these helpers are called subagents, and version 0.2.89 added two functions to retrieve their conversation history from sessions. `listSubagents()` lists the subagents, and `getSubagentMessages()` fetches a subagent's messages. Felix can list the subagents for the faulty session and then read the history of the one that supplied the figure.

The same release extended `getSessionMessages()`, which returns session history, with an `includeSystemMessages` option. It is optional, and Felix enables it when he wants system messages included in the history that his debugging view displays.